Fast mode requests on the Claude API, those sent with `speed: "fast"`, are subject to their own rate limits, separate from the standard ones. These limits apply to every model that has fast mode. Exceeding one produces a 429 error with a `retry-after` header. The Rate limits page in the Claude Console shows the limits, and the `anthropic-fast-*` response headers let an application track its usage against them. The request field in JSON is:

```json
{
  "speed": "fast"
}
```